Hannah maintains the in-house service that signs tokens for her company's batch jobs. She is deciding how long each token should stay valid and wants to know the longest span Anthropic will accept from her issuer.

That limit appears as `max_jwt_lifetime_seconds`, a read-only Number on each issuer in the `anthropic_federation_issuers` data source of the Anthropic Terraform provider. It is the maximum allowed spread from `iat` (issued-at time) to `exp` (expiry time) for assertions from that issuer. The value ranges from 1 to 176400 seconds, which is up to 49 hours.

```hcl
data "anthropic_federation_issuers" "all" {}

output "max_lifetimes" {
  value = { for i in data.anthropic_federation_issuers.all.items : i.id => i.max_jwt_lifetime_seconds }
}
```

Hannah's service must put both `iat` and `exp` in every assertion. An assertion with a missing `iat` is rejected.